A guitar-practice app for iPhone and Mac generates short exercise tips with Apple's on-device model. For month-long lesson plans the developer would prefer Claude, but he dreads maintaining a second set of Swift calling code beside the one that already works.

Anthropic released a Swift package in beta on June 9, 2026 that addressed this. It added Claude to Apple's Foundation Models framework as a server-side `LanguageModel`, so an app could call Claude through `LanguageModelSession`, the same API used for Apple's on-device model.

The platforms were iOS 27, macOS 27, visionOS 27, and watchOS 27 (beta). The practice app can keep quick tips on the on-device model and send lesson plans to Claude, with both going through `LanguageModelSession`. Claude runs server-side in this arrangement, not on the phone or the Mac.